Background sub-agents got a more compact display in the Claude Code VS Code extension with version 2.1.304 (October 19, 2026). The release changed them to show as one status line under their Agent card, where previously every step streamed into the chat. The full transcript was not removed: it stays available in `/tasks`.